Fast mode for Claude Opus 5.6 is offered on two platforms: Claude Models on Google Cloud (Anthropic managed) and Claude Models on Google Cloud (Google managed). Fast mode runs the same model with faster inference and is requested with `speed: "fast"`. The Claude API does not list Claude Opus 5.6 among its fast mode models, and Microsoft Foundry does not list it either.